In testing, a language-learning app's deck builder always moved through its stages one after another, so the developer plans to track progress with a counter into the stage list.

That matches today's behavior of dynamic workflows in Claude Managed Agents (beta): the `phases` list on `workflow_run.created` holds all of a run's phases, which run singly, in order, each at most once. The API doesn't promise any of this.

Sturdier tracking keeps a set of open phases. Each `workflow_run.phase_ended` is matched to its start by `phase_started_id`, never by position. Phases are told apart by `id`, since two can share a `name`. The interface also needs to cope with an empty `phases` list, more than one open phase, a started phase missing from the list, and listed phases that never start. For an unlisted phase, the id serves as the label.